Say an agent lists a directory with a shell tool, and a worker in your sandbox returns the output. On the next model call, your self-hosted Claude Managed Agents server transmits the conversation up to that point, and both the command and its output are in it. They go to your inference provider, which is the Claude API unless you configure another. The command is a tool input, the output is a tool result, and each model call carries both kinds of content from the conversation so far.